**Q: My understanding is that the NTT, Mizuho and Mercari session at Code with Claude dealt with moving AI past the pilot phase, and with future plans too. Is that right?**

Yes, both topics were part of it. The Code with Claude session "Building AI-native across industries with NTT, Mizuho and Mercari" covered three things. One was where each company placed its first serious bet. Another was what it took to get from pilots to production. The third looked ahead to the bets coming next. Taken together, the topics ran from the early choices that NTT, Mizuho and Mercari each made, through the move into production, to what lay ahead.